**Q: What happens in Claude Code if the language server for a file won't start? Do lookups just come back empty?**

They come back as errors. Claude Code returns an error result for each LSP tool call on a file whose language server it can't start. The LSP tool is what Claude calls for navigation such as jumping to a definition or finding references, and every such call on that file gets the error.

When you see this, remember how the setup is split: Claude Code takes the language server's configuration from your code intelligence plugin, but the server binary is something you install yourself. Confirm that the binary is installed.